**Q: I'm new to this. Claude Science gave me an interactive chart, and the points are tiny and crowded. Do I have to ask Claude for every number I want?**

You don't. Claude Science animations and interactive visualizations in Claude give you two ways to look closer on your own. Zoom in to enlarge the crowded area, or point to the data to read its values directly.

Both actions happen in the interactive viewer, which opens beside your chat when you select the result in Claude's answer on a computer. On a phone or tablet you get a picture of the result or its text instead, so switch to a computer to zoom and read values.